**A PDF-only extractor and real-world legal documents**

*Our Python prototype pulls text out with `pypdf`, sends it to Claude, and works great. Anything about intake I should revisit before real users upload agreements?*

Yes, revisit the file types. A prototype that extracts text from PDFs covers one format, while real-world legal documents might arrive in a variety of formats, such as PDFs, Word documents and text files. Your data extraction pipeline, the step that turns files into text ready for Claude to summarize, has to convert all of the formats you expect to receive. List what your users will actually send, then confirm that each type has a conversion path. If Word files are on that list, PDF extraction alone leaves the pipeline incomplete.